Users of a smart-home assistant can pair a new thermostat in the middle of a chat, and Claude then needs a way to control it. The developer's workaround is to add a definition to the `tools` array, but with prompt caching, modifying tool definitions invalidates the entire cache: tools, system and messages.

The Claude Messages API offers another route. Leave `tools` as first sent, append a mid-conversation system message (`{"role": "system"}`), and put the thermostat tool's definition in a `tool_addition` block inside it. The same block serves to change the definition of an existing tool.

Three conditions apply. The model must support mid-conversation system messages, which rules out Claude Sonnet 5. The request needs the `inline-tools-2026-09-15` beta header. The platform must accept that header. Even then, some cases still cause a cache miss.